**Q: Is the version header mandatory when I add a user to an RBAC group with the Claude API? And what value do people send?**

For the Add RBAC Group Member endpoint (`POST /v1/organizations/rbac_groups/{rbac_group_id}/members`), `anthropic-version` is an optional header whose value is a string. Anthropic's curl example for this endpoint includes it with the value `2026-10-21`:

```bash
-H 'anthropic-version: 2026-10-21'
```

In that example it appears alongside `Content-Type: application/json` and an `Authorization: Bearer` header carrying the API key. The endpoint itself is only available to Claude Enterprise organizations, as part of the RBAC Groups API, and it cannot modify groups provisioned by an identity provider (source type `"scim"`).